**Five mistaken assumptions about Helm upgrades of self-hosted Claude Managed Agents**

These assumptions concern a Kubernetes upgrade to release 0.20.0, at the stage where servers are stopped and the database is backed up.

**"The `--wait` flag covers a migration of any size."** A migration is the schema change that the new release applies before it starts the server. When the database is larger than a few gigabytes, add `--timeout 30m` to the server command so that Helm waits for it. The base command, run from the top directory of the new archive, is:

```bash
helm upgrade cma-server kubernetes/server/chart --namespace cma-server -f cma-server-values.yaml --wait
```

**"With the servers stopped, nothing can get in the migration's way."** A long-running query can block it, and so can a long-running transaction. Look at `pg_stat_activity` in the database for both before running Helm.

**"The server command always brings stopped servers back."** It doesn't when autoscaling is in use. Autoscaled servers have their own two-step procedure for starting.

**"One sandbox command handles every environment on every cluster."** Each environment needs its own run, after the server command succeeds, with its own Helm release name, namespace, and sandbox values file:

```bash
helm upgrade cma kubernetes/chart --namespace cma -f cma-values.yaml --wait
```

One kind of cluster skips this command. On GKE 1.36.3-gke.1767000 or later with sandboxes on the `v1alpha1` API, follow the steps for that GKE version. Both conditions have to hold, so any other cluster uses the command above.

**"Helm reported success, so clients can reconnect."** The test of a working upgrade is a new session in which the agent is asked to run a command. Clients resume sending messages only after that command runs. Work that was held for the upgrade, such as replacing exposed secrets, follows.